**"Git is required" in the Claude Desktop Code tab**

"Git is required" appears because **Code** tab sessions that run in their own worktree need Git. Install Git from git-scm.com/downloads, or Git for Windows from git-scm.com/downloads/win on Windows, and try again. One exception concerns older Windows builds: Claude Desktop versions before 1.49585.0 asked for Git before starting any local session. If you get the prompt on Windows and aren't using worktrees, update the app.